Decision Tree Navigation, nicknamed "The Altitude Dance", is Skill 5 within the scientific-problem-selection skill of Anthropic's bio-research plugin, published in the GitHub repository anthropics/knowledge-work-plugins. It teaches a researcher to move fluidly between two modes of work. Level 1 is execution, or getting things done, and Level 2 is strategic evaluation, or critical thinking. The skill gives a practical reason for this movement: research projects rarely unfold linearly, and they require frequent course correction.